Once a chart is written, the `/claim-chart` skill in the litigation-legal plugin of Anthropic's claude-for-legal repository has Claude give a one-screen readout. It covers the claims or counts, targets, jurisdiction and phase; element counts by state; the gap list for civil charts or the needs-evidence list for patent charts, which is the priority list; and the locations of the output files. The readout also reminds the user that every cell is a lead and that the chart is a draft, not a contention, brief or order of proof.